**Q: I committed a masked `GITHUB_TOKEN` entry to our repo's `.claude/settings.json` so the whole team gets it, but it does nothing. I thought this setting was allowed in every Claude Code settings file?**

The `sandbox.credentials.envVars` setting is allowed in any settings file, with one exception that you've run into: Claude Code drops `mask` entries found in the project file `.claude/settings.json` and in the local file `.claude/settings.local.json`. Move the `mask` entry to your user file, `~/.claude/settings.json`, or to the managed settings your organization deploys.

Two merge rules are also worth checking. Claude Code combines the `envVars` arrays from every settings scope the session loads, so entries from different files add up. And if one variable shows up with both modes, `deny` is the one applied.